# Two kinds of shared Slack channel and how Claude Tag treats them

Claude Tag, the Claude app that people mention as `@Claude` in Slack, behaves differently depending on who shares a channel. A Slack Connect channel is shared with another company. A channel can also be shared across workspaces inside one Slack Enterprise Grid. The two cases have separate rules.

**Slack Connect.** Claude is off in these channels by default, and it posts no notice to say so. A person who mentions it gets nothing back. An Owner or a Claude Tag admin can turn Claude on for Slack Connect channels. The company that set Claude up in the channel may also limit it to its own members. In that case Claude's reply is visible only to you and starts "This is a shared Slack Connect channel, and here I only act on requests from people in the host organization with a connected Claude account".

**Enterprise Grid.** What matters here is which Claude organization the workspaces belong to. If all of them belong to your one Claude organization, and an admin hasn't turned Claude off for these channels, Claude answers. It does so with only the organization's default access and settings, which means a repository or an instruction configured for that channel does not apply. A notice in the thread mentions this from time to time. If the workspaces are connected to different Claude organizations, no answer comes, and Claude posts "This channel is shared among several Claude workspaces, so Claude cannot respond here".

For either kind of channel, the usual way forward is to mention Claude in a DM or in an internal channel that belongs to a single workspace.